# Decision guide: what to load and create in Phase 5 of `/plugin-dev:create-plugin`

Phase 5 (Component Implementation) of `/plugin-dev:create-plugin`, a command in the plugin-dev plugin for Claude Code, begins each component type the same way: Claude loads the plugin-dev skill that covers it. The rest depends on what the plugin needs.

**Does it need skills or agents?** Load skill-development for skills and agent-development for agents.

**Does it need slash commands?** For a new plugin, write them as `skills/<name>/SKILL.md`. Use `commands/` only when maintaining an existing plugin with that layout, and load command-development only when the user explicitly asks for the legacy format. Such files get a clear description and argument-hint, the smallest necessary allowed-tools, instructions written for Claude, and usage examples and tips.

**Does it need hooks (event-driven automation)?** Load hook-development and put the configuration in `hooks/hooks.json`. When the logic is complex, prefer a prompt-based hook. Use `${CLAUDE_PLUGIN_ROOT}` for portability, keep any hook scripts in `examples/` rather than `scripts/`, and test with validate-hook-schema.sh and test-hook.sh.

**Does it need an external service through MCP (Model Context Protocol)?** Load mcp-integration and create `.mcp.json`. Choose stdio for a local server and SSE for a hosted one. Set command and args with `${CLAUDE_PLUGIN_ROOT}`, add an extensionToLanguage mapping if it is an LSP, and add environment variables as needed. Document the required variables in the README and provide setup instructions.

**Does it need user configuration?** Load plugin-settings. Place a settings template in the README, create a sample `.claude/plugin-name.local.md` as documentation, implement settings reading in hooks or commands where needed, and list `.claude/*.local.md` in .gitignore.